A university technology transfer officer handles many kinds of patent questions in a week, from checking for earlier inventions to surveying a whole field. Before adding anything to Claude, he wants to see whether one plugin has tools for that range.

The IP Author plugin's search and analysis tools include `search`, `prior_art_search`, `freedom_to_operate`, `landscape`, `landscape_status`, `evidence_of_use`, `sep_analysis`, `examiner_compare` and `filewrapper_search`. Five of the names line up with the guided workflows that IP Author offers: prior-art, freedom-to-operate, patent-landscape, evidence-of-use and SEP-essentiality, where SEP means standard-essential patent. The name `examiner_compare` matches the plugin's ability to compare examiners, and `filewrapper_search` refers to file wrappers, the records of an application's examination. Together they cover the officer's range. The IP Author listing in the Claude marketplace adds that results are research support, not legal opinions, and that qualified counsel should review them.